No removal, no replacement and no recovery after deletion are the three limits to weigh before confirming a key for a workspace on Claude Platform on AWS. An attached AWS KMS key stays on the workspace, with no way to detach it or swap in a different one. Deleting that key leaves Anthropic unable to recover the data it protects. These limits come with the attach step of customer-managed encryption keys (CMEK), which is irreversible.